**Q: I'm adding tools to a Claude API request that has thinking turned on. On the very first turn, what takes up my context window, and what am I billed for as output?**

On that first turn, the input is your tools configuration plus the user message. When Claude decides to call a tool, its output is a thinking block (its reasoning), a text response, and a tool use request. Every one of those five components counts toward the context window, which is all the text the model can reference while responding, including the response itself. For billing, all three output components are charged as output tokens, so the thinking and the tool use request are output just as the visible text is.